Did the application use Bedrock's invocation metrics, or merely discard them? The answer decides what an upgrade to the `anthropic` Python SDK 1.x costs. Code that consumed the metrics from the stream no longer gets that data, and its maintainers are asked by the SDK to open an issue. Code that only threw the data away can have its filtering removed, since 1.x no longer yields the `amazon-bedrock-invocationMetrics` frame.